After a long lunch, Devon came back to a Claude Code session he had left open since morning. Earlier, Claude had been pulling prices from supplier websites into a spreadsheet file. Now it couldn't touch the browser at all, and he was about to quit the terminal and start everything over.

The step Devon should take is a smaller one. Claude Code's Chrome integration, which lets Claude act in the browser through the Claude in Chrome extension, can drop its connection during a long session after a period of inactivity. The remedy is to run this command at the Claude Code prompt:

```text
/chrome
```

In the menu that appears, Devon selects "Reconnect extension". One caveat applies: before Claude Code v2.1.290, that option didn't restart a failed connection, so on an earlier version he should update Claude Code if the tools don't return.